While preparing a workshop on how agents hand work to helpers, a coding instructor wants to tell students how many specialists Anthropic's email-agent demo offers and what they do. He checks `email-agent/agent/CLAUDE.MD` in the repository anthropics/claude-agent-sdk-demos, the guide that helps the demo's agent choose a subagent, a helper agent specialized for certain operations.

Under "Available Subagents", the guide lists exactly one entry, `inbox-searcher`. Its stated purpose is "Email search specialist for finding relevant emails through iterative searching". Iterative searching means working toward the right messages over repeated searches, and the guide also mentions discovering emails through progressive refinement. The instructor can tell his class that, although the guide describes subagents in the plural, `inbox-searcher` is the only one it names. Students who run the demo should do so on their own machines, since it is meant for local development only.